Endpoint-managed policy is policy placed on the host machine, such as an MDM plist, a registry policy, or a managed settings file. The Claude Agent SDK loads it from the host whatever value `settingSources` (`setting_sources` in Python) has, including an empty array. To disable endpoint-managed policy, remove the managed settings file, plist, or registry policy from the host itself.